A freelance developer named Omar inherits a C# desktop tool whose Anthropic dependency is stuck at 12.3.0. The client asks him to try several newer models and a quicker response option, and Omar has to work out how far to upgrade.

The Anthropic C# SDK added these in early 2026, release by release:

- Version 12.4.0 (2026-02-05) added Claude Opus 4.6 and adaptive thinking.
- Version 12.5.0 (2026-02-12) enabled fast mode for `claude-opus-4-6`.
- Version 12.6.0 (2026-02-17) added `claude-sonnet-4-6`.
- Version 12.12.0 (2026-04-07) added support for `claude-mythos-preview`.

The quicker option the client mentioned is fast mode, which that release enabled for `claude-opus-4-6` specifically. For Opus 4.6 with fast mode, Omar needs 12.5.0. Adding Sonnet 4.6 raises the floor to 12.6.0, and covering `claude-mythos-preview` as well means 12.12.0 or later.